**Signature verification on Inference hooks requests: custom scheme or a standard one? And is signing automatic?**

It's a standard one. Anthropic signs each Inference hooks request according to the Standard Webhooks specification, which lets your AI security server verify that the call came from Anthropic. Signing has a precondition, though: it applies once your Claude Enterprise organization generates its signing secret, so generate the secret before you rely on verification.

The request itself is an HTTPS `POST` to the endpoint your organization has configured for its AI security server, the service that evaluates content and answers allow or deny. The request body carries the conversation transcript.